Coaches using a soccer analysis chat app upload a match and then watch a disabled text box for minutes. The developer locked the input on purpose, believing Claude can't take a new question until the `analyze_match` tool has returned.

Async tools on the Claude Messages API lift that restriction. The application answers the `analyze_match` call immediately with a `tool_result` whose `status` is `"running"`, and the conversation stays usable. While the analysis runs, Claude can tell the coach what's happening, answer the coach's next message, such as a question about a training drill, and call the app's other tools.

To set this up, the developer declares the wait tool, `{ "type": "wait_20261101", "name": "wait" }`, in `tools`, leaves the definition of `analyze_match` untouched, and sends a second `tool_result` for the same call when the analysis is ready. No beta header of its own is required for the feature.